**Q: I've been in-house for years, and tools that flag everything make me wary. Why would the open source review in Anthropic's ip-legal plugin lean toward flagging too much instead of too little?**

The oss-review skill in the claude-for-legal GitHub repository treats the two errors as unequal. It calls under-classifying license risk a "one-way door": a ship decision made on a permissive-by-default assumption becomes a source-disclosure obligation or an injunction months later. Over-flagging is a "two-way door," because the attorney narrows the list in review. One mistake can be corrected at the review stage, while the other surfaces after the code has shipped. That reasoning is why the skill tells Claude to mark a license it cannot confidently classify as "needs review" instead of permissive.